Claude users who want Model Context Protocol (MCP) integration and tooling for Azure can find a plugin for that purpose in the Claude marketplace on claude.com. That plugin is named Azure MCP Server, and its marketplace page offers an "Add to Claude" option for adding it to Claude.